A bracketed placeholder in a draft grant report means the nonprofit's documents didn't contain something the report requires, either a number or a reason. Program and financial records may show that an outcome fell below its goal without saying why, and Claude turns to the user for that kind of answer. Filling each bracket before submission is the user's job. Claude handles missing information this way in the /grant-reporting skill, part of Claude for Nonprofits and used in Claude Cowork.